**Troubleshooting: An Idle Managed Agents Session Will Not Take a New Message**

**Symptom.** A Claude Managed Agents session shows the status `idle`, yet it does not accept a `user.message`.

**Background.** Sessions normally take events while `idle` or `running`, queuing messages and handling them in sequence. The `idle` status covers several situations, though. The agent may simply want a `user.message` to continue. It may be blocked until it receives a `user.custom_tool_result` or a `user.tool_confirmation`. It may also be paused because the session budget cap was reached.

**Diagnosis.** Read the attached `stop_reason`, which explains why the agent stopped working. Two values restrict input:

- `requires_action` means the session is waiting on your client.
- `budget_reached` means the session is paused at its budget.

**Cause.** In either state the session accepts only settle events. A settle event resolves work that is already in progress and does not start anything new. There are four:

- `user.tool_confirmation`
- `user.tool_result`
- `user.custom_tool_result`
- `user.interrupt`

**Fix.** For `requires_action`, send what the agent is waiting for. If it is blocked on a custom tool, for instance, reply with `user.custom_tool_result`. For `budget_reached`, expect that the pause admits settle events and no new work.

**Exception.** With async tools, a session that is waiting on your client will usually accept a `user.message` alongside settle events. That exception concerns sessions waiting on you and is not guaranteed in every case.